**What counts as "the same organization" when copying Claude Desktop 3P data between devices? Our MDM profile does nothing except point at a bootstrap server.**

A profile like that is still treated as MDM. For Claude Desktop on third-party (3P) under MDM, two things must hold: the managed configuration is on the new device before Claude Desktop launches, and `deploymentOrganizationUuid` matches. Either both devices' managed configurations set it to the same value, or neither one sets it.

Organizations that use the Enterprise Admin Console have no managed configuration to deploy. There, the match comes from the user: when the app prompts them to sign in to Claude, they choose the account and organization they used on the old device.